Server denials under the `auto` tool permission are not cross-posted in Claude Managed Agents (beta) multiagent sessions. Cross-posting is how a subagent's request for approval or for a custom tool result appears on the primary thread. A call the server denies skips that path: its event and its error tool result show up only on the subagent's own thread stream. A client that follows just the primary thread therefore never sees these denied calls.